**I'm setting up my first Claude Code plugin marketplace and was just going to call it "plugins" or "tools". It's my repo, so the name doesn't really matter, right?**

It does matter. A Claude Code user can't have two marketplaces with the same name, so a generic name can collide with a marketplace from another author that your user also wants. Pick something that other authors are unlikely to choose, and set it as the top-level `name` in `.claude-plugin/marketplace.json`, the catalog file that lists your plugins.

That name is also what users type after the `@` when they install. With a marketplace named `your-marketplace` and a plugin named `deploy-helper`, the command is `claude plugin install deploy-helper@your-marketplace`.